A former adjuster, now reviewing AI tools for a training firm, sees that a quote off by 30 cents was marked right while a well-written letter was marked wrong. She asks what standard the `desk_agent` eval in the Claude Cookbooks applies to each of its three auto claims jobs.

A quote passes with the right verdict and an amount within 50 cents of the answer key, so a 30-cent gap is acceptable when the verdict matches.

A letter has three requirements: the right template, the right "Pay After Acceptance" entry for the loss state, and the template's approved wording with the decision's figures filled in. Good prose that departs from the approved wording doesn't meet them.

A pre-screen must list exactly the prior claims that count and give the right score.